# Design Note: The `add_item` App Tool for a Shopping List MCP App

**Goal.** Claude needs an action that adds an entry to the shopping list a user currently has open.

**Placement.** In MCP Apps, each rendered instance of the app's UI in Claude is called a view, and Claude gets an action in the app when the view's script registers an app tool. `add_item` therefore goes in the view's TypeScript script, which targets `<ul id="items"></ul>` in the view's HTML.

**Mechanism.** The design uses `app.registerTool` from the MCP Apps SDK with a zod schema. This sets two dependency floors: `@modelcontextprotocol/ext-apps` at 1.7.0 and zod at 4.2. The script is bundled, since it imports packages by name.

**Shape of the call.** Three arguments go in: the tool name, an object with `title`, `description` and `inputSchema`, and an async function that receives the input, updates the DOM and returns text content.

```ts
import { App } from "@modelcontextprotocol/ext-apps";
import { z } from "zod";

const app = new App({ name: "Shopping list", version: "1.0.0" });

app.registerTool(
  "add_item",
  {
    title: "Add item",
    description: "Add an item to the shopping list that is open in this view.",
    inputSchema: z.object({ name: z.string().describe("The item to add") })
  },
  async ({ name }) => {
    const item = document.createElement("li");
    item.textContent = name;
    document.querySelector("#items")?.append(item);
    return { content: [{ type: "text", text: "Added " + name + "." }] };
  }
);

await app.connect();
```

**Ordering.** `app.connect()` is the last line, which lets the view declare the `tools` capability as it connects.

**Known limit.** Some organizations and conversations lack app tools, so the list has to keep working without `add_item`.